What should go into an interim note about a half-proofread novel? A developer at an ebook publisher has drafted one that lists every typo since chapter one and never mentions that checking continues.

With async tools on the Claude Messages API, such a note is a progress update: a further `tool_result` for the slow call, with its `tool_use_id` and `"status": "running"`. Its `content` has three parts. It carries the job ID, it says that the work is still running, and the rest is only output that the application hasn't sent before. A test-run update shows the pattern:

```text
Job 12: 120 of 228 tests done so far. FAILED test_login
```

For the novel, that could read `Job 3: 14 of 30 chapters done so far. Typo in chapter 13`. Typos reported in earlier updates stay out.